**Q: What would a realistic job for a redesigned Claude Code project look like?**

Anthropic gave two examples in its September 17, 2026 announcement. In the first, you configure a project, set a goal to reduce your app's checkout p75 (75th percentile) latency, and ask Claude to profile each endpoint, test optimizations and open pull requests (PRs) in parallel threads. In the second, you connect your API, web and mobile repos and set a goal to retire a deprecated v1 endpoint. Claude creates one thread per repo to migrate the callers, run the tests and open PRs, and then tells you which PRs need to merge first.